**Q: The browser test went fine. I take it the desktop tool in computer-use-best-practices also runs headless in the background, so I can keep working while it goes?**

No, the desktop tool moves the real mouse and keyboard. The `first-run` skill for this demo, in Anthropic's claude-quickstarts repository, tells Claude to warn the user of that again before trying it. It can be tried once the macOS Screen Recording and Accessibility permissions are granted, for example:

```bash
python -m computer_use "open TextEdit and type hello world"
```

The demo's README strongly discourages running the agent outside of a virtual machine and says to use a disposable macOS VM. It warns that there are no safeguards against the agent uploading screenshots containing sensitive information to the API, deleting or overwriting important data, or operating any application.